**Q: A colleague and I take turns signing in to Claude Code on one workstation, same company org. I assumed each account keeps its own approval of the server-managed settings, so why was I asked again?**

The approval isn't stored per account. With a claude.ai login saved by `/login` or `claude auth login`, or with the keyless Console sign-in, Claude Code keeps a single approval per organization, and it belongs to whichever account approved most recently. In sessions where Claude Code asks for approval, the dialog returns when another account signs in to that organization or when the settings requiring approval change. Sessions on v2.1.315 or later that qualify to skip the dialog, which requires a saved Team or Enterprise claude.ai login, apply the settings without asking.